**What does a browser action from Claude look like in the response?**

*I'm parsing responses myself and expected one tool called "browser" with an action field inside it. How do I tell which action Claude wants?*

Read the block's `name`. With the Claude API's browser toolset (`browser_toolset_20260801`), each action is a separate member tool, such as `navigate`, `read_page`, `left_click`, `type` or `screenshot`. Every call arrives as a `tool_use` block with three things to look at. The `name` is the member tool being called. The block carries `"toolset_name": "browser"`, which marks it as belonging to the toolset. The `input` holds only the parameters of that member tool.

Expect several such blocks in a single turn, since that is common. Your parser should collect all of them and not stop at the first.